*When the agent ends a script in the middle of a command, does the command get to finish? I found a half-written archive in my Claude Managed Agents cloud environment (async tools).*

It doesn't. In a cloud environment with async tools (Managed Agents beta, header `managed-agents-2026-04-01`), ending a script makes the server end that script's running command, along with any background processes the command started. The command has no opportunity to clean up, which is how partly written files like your archive, or leftover locks, come about.

The agent isn't the only trigger. The server does the same thing when it ends a script at the memory limit that a thread's open scripts share. After either event, verify the files that the command was writing before reusing them.